Eight product announcement pages sit open in Kenji's browser, and the marketing analyst wants Claude to summarize all of them before a meeting. Several of the pages build their text with JavaScript after loading, and he doubts that a simple page reader would see it.

The fetch tool in the TinyFish plugin for Claude addresses both concerns. It reads a web page and extracts clean, token-efficient content, meaning text that takes up fewer of the tokens a model reads, and this includes JavaScript-rendered pages. With it, Claude can read, summarize, or scrape up to 10 URLs at once. Kenji's eight addresses fit within that limit, whereas a list of twelve would exceed it. In the plugin's tool list there is a tool named `fetch_content`.